**Q: Concrete paths, please. Which folders should my client scan for Agent Skills?**

Within each scope, consider scanning two directories: your client's own native location and the cross-client `.agents/skills/` location. With project-level and user-level scopes, that gives four paths:

```
<project>/.<your-client>/skills/   # project, your client's native location
<project>/.agents/skills/          # project, cross-client interoperability
~/.<your-client>/skills/           # user, your client's native location
~/.agents/skills/                  # user, cross-client interoperability
```

Here `<your-client>` stands for your client's name and `<project>` for the project directory. Project-level paths are relative to the working directory and hold skills for one project or repository. User-level paths are relative to the home directory and hold skills available across all of that user's projects. These paths apply to an agent that can scan a filesystem.